A function that handles hook events in the Python Agent SDK (`claude-agent-sdk`) accepts three parameters in order and gives back an awaitable `HookJSONOutput`, which an `async def` function does naturally. First comes the typed hook input, then the tool use identifier (a string or `None`, relevant to tool-related hooks), then the hook context. This shape is named `HookCallback`.

```python
async def my_hook(
    input: HookInput, tool_use_id: str | None, context: HookContext
) -> HookJSONOutput:
    ...
```